**Q: First time seeing a block with `type: "compaction"` in a Claude API response. What is it, and what's inside?**

In the Claude API's beta Messages API (`POST /v1/messages`), a `compaction` content block is a summary that stands in for the messages it summarizes. Besides `type`, it has four fields:

- `content` is the summary text, or null when no summary was produced.
- `encrypted_content` is a string or null that holds opaque metadata from prior compaction.
- `signature` is optional and holds a signature over the summary. Blocks carry it under the compact-2026-09-04 beta.
- `tool_changes` is optional and, under compact-2026-09-04, holds `tool_addition` and `tool_removal` blocks.

```json
{
  "type": "compaction",
  "content": "<summary text>",
  "encrypted_content": null,
  "signature": "<signature>"
}
```

The `encrypted_content` and `signature` values go back verbatim with the block.